**Having Claude Code check changes for bugs**

*What's the command to review code? And does it only handle my current changes?*

The bundled `/code-review` skill in Claude Code (alias `/review`) looks for correctness bugs. With no target it reviews the current diff, but you can pass a PR number, a branch, or a path.

It also accepts an effort level of `low`, `medium`, `high`, `xhigh`, or `max`, or you can pass `ultra`, which runs a deep, multi-agent review in the cloud.

```
/code-review
/code-review high 1234
/code-review ultra
```

The first line reviews your current diff, the second reviews pull request 1234 at `high`, and the third starts a cloud review.